An environment variable was renamed in a cycling-gear shop's CI system, and a deploy job ran to completion with a blank where an artifact hash should have been. The developer now wants to know where else a blank or loose reference passes silently.

The Claude Enterprise MCP tunnel chart has two such places. Helm takes the chart as `tunnel:<chart-version>@<chart-digest>`, and with an empty digest it installs whichever chart the registry serves. A script that supplies the digest has to stop on an empty value:

```bash
[ -n "$CHART_DIGEST" ] || { echo "chart digest is empty" >&2; exit 1; }
```

Argo CD 3.1 or later has the same exposure through `targetRevision`. A version in that field makes it deploy whichever chart the registry serves, so the field must hold the digest:

```yaml
targetRevision: <chart-digest>
```

In both tools, the digest is the one from the chart that the team verified.